Foundation-tier action logging in Anthropic's guide "Zero Trust for AI agents" means comprehensive logs of agent actions with timestamps and context. All tool invocations, data access and external communications are logged. The records include the agent's identity, the details of the action and the context of the request, and they are retained according to regulatory requirements. Foundation is the guide's entry tier, its minimum viable security for smaller deployments or initial implementations.